Six prompt strings are written in Anthropic's Acme Insurance chatbot for the Claude API, but only five of them get merged. The sixth, `IDENTITY`, is the system prompt that casts the assistant as Eva, and it stays separate. The Python code concatenates the general company text, the two product descriptions, the sample dialogues and the guardrail rules, putting one space between neighbors:

```python
TASK_SPECIFIC_INSTRUCTIONS = " ".join([STATIC_GREETINGS_AND_GENERAL, STATIC_CAR_INSURANCE, STATIC_ELECTRIC_CAR_INSURANCE, EXAMPLES, ADDITIONAL_GUARDRAILS])
```

The merged result is stored under the name `TASK_SPECIFIC_INSTRUCTIONS`.